**sec-default and names of plugins the organization seats**

At `tool.register`, Claude Code's sec-default mod refuses a `user`-tier plugin whose name reads as a plugin that the organization seats itself. Those are the plugins in `prependPlugins` or `appendPlugins`, and ids that managed `enabledPlugins` turns on by `true` or by a version list. It also refuses a name that reads as an MCP server declared in such a plugin's manifest, which the engine spells under the plugin's scope:

```
mcp__plugin_<plugin>_<server>__
```

A plugin's own MCP servers are unaffected, because the engine connects them from the manifest and not through `tool.register`.